Someone may be impersonating the private route that carries Claude's requests to a construction firm's bid-estimating server, and the firm wants its connections closed now. The developer asks whether the route can be paused and switched back on later.

The route is an MCP tunnel in Claude Enterprise, and the compromise response has an Owner (Owner or Primary Owner) archive it:

1. Go to **Organization settings > Tunnels**.
2. Open the tunnel's three-dot menu and select **Archive**, which closes its connections.
3. Tell the engineer who runs the stack.

A tunnel that is already archived doesn't need this again. Archiving can't be undone, and the firm adds its connectors again afterward with new URLs. If an Owner's account is the only thing that could be compromised, each tunnel is checked first, and only one with an unknown certificate or token is archived.